**Q: I'm new to Zoom's Video SDK on Linux, and the API looks huge. Is there one mental model I can learn, or does every feature work differently?**

There is one model, according to the Zoom plugin in Anthropic's knowledge-work-plugins GitHub repository (under `partner-built/zoom-plugin`). That plugin is a Claude plugin for planning, building and debugging Zoom integrations. Its Video SDK Linux guide on the SDK architecture pattern says that any Zoom Video SDK feature can be implemented with the same three steps:

```
1. Get Singleton/Helper → 2. Implement Delegate → 3. Subscribe & Use
```

First you obtain the main SDK object or a helper for the feature you want. Next you implement a delegate, which is an interface whose callbacks receive events from the SDK. Finally you subscribe to the data and use the feature.